An IT administrator wants to supply a Claude Code plugin's setup answers through managed settings. The plugin also has MCP servers with their own user-supplied values, and he isn't sure how to nest everything or which kinds of values are accepted.

The key for this is `pluginConfigs`, which works in user or managed settings. Its value is an object that maps a plugin ID to another object. That inner object has an `options` field, which maps each option name to a string, number, Boolean, or array of strings. It can also have an optional `mcpServers` field, which holds per-server user configuration values in the same shape. An entry with one string option looks like this:

```json
{
  "pluginConfigs": {
    "deployer@acme-tools": {
      "options": {
        "api_endpoint": "https://api.example.com"
      }
    }
  }
}
```

The key is meant for non-sensitive answers only.